**What status goes with `sandbox_egress_restricted`?**

*I'm building a table that maps error codes to HTTP statuses for our Claude API wrapper, and a colleague mentioned this code for the call that changes a workspace member's role. Is it real, and is it a 400 like the limit error?*

The code is real, but its status is 403. The Claude API's Update Workspace Member endpoint, `POST /v1/organizations/workspaces/{workspace_id}/members/{user_id}`, can return `sandbox_egress_restricted` with HTTP status 403. The string appears in the response body as the value of `error.details.error_code`.

For your table, the endpoint's other specific code, `workspace_member_limit_exceeded`, is the one paired with 400. Leave room for the general HTTP errors as well, since any method can return those.